All of `github.com`, `gitlab.com`, and `bitbucket.org`, down to each repository and path, counts among the package manager hosts in Claude Managed Agents (beta). These are places where strangers can post content and where code running in the sandbox can send files. In a `limited` environment, one switch opens that whole set of hosts: `allow_package_managers`, written `allowPackageManagers` in the Java and PHP SDKs and `AllowPackageManagers` in the C# and Go SDKs.